While exploring an unfamiliar TypeScript project, a new hire notices that Claude Code stops to ask permission just to list files that match a wildcard, and again whenever a command begins by stepping into the project folder. He clicks approve so often that he stops reading the prompts.

Updating to Claude Code 2.1.111, released April 16, 2026, removed those two interruptions. Read-only bash commands containing glob patterns, meaning wildcards such as `*` that match file names, no longer triggered a permission prompt. This command is an example:

```bash
ls *.ts
```

Commands that start with `cd <project-dir> &&` also stopped prompting, where `<project-dir>` is the project's directory. The glob change was stated for read-only commands, so it covered lookups like the listing above.